**Can I leave `speed: "fast"` in all our configs when upgrading to Fable 5.2 or Mythos 5.2? Some of them are Managed Agents.**

Not in all of them. In Claude Managed Agents, remove `speed: "fast"` from the agent's `model` object when you move to Claude Fable 5.2 or Claude Mythos 5.2. For Messages API requests, check the fast mode availability list for the specific model you're moving to, and keep the setting only on platforms and hosting options that list it. Remove it on all others.

Microsoft Foundry is a special case: Claude Fable 5.2 fast mode on deployments hosted on Anthropic uses a `claude-fable-5-2-fast` deployment, with `speed` omitted.